**Python in Claude Code cloud sessions**

Python 3.x is pre-installed in every Claude Code cloud session, the kind of session that runs in a cloud environment instead of on your own machine. Alongside the interpreter come pip, poetry, uv, black, mypy, pytest, and ruff. Data packages are included as well, such as pandas, SciPy, matplotlib, and scikit-learn. Cloud sessions are available on Pro, Max, Ultra, and Team plans, and for Enterprise users whose seat includes Claude Code.